**Q: MCP task seems stuck. When can my client give up on it?**

Check the task's `ttlMs` field, its time to live in milliseconds. Under SEP-2663, the MCP Tasks Extension proposal created 2026-04-27, a client MAY treat a non-null `ttlMs` as a backstop. If the task's observable status has not reflected the update once `createdAt` plus `ttlMs` has elapsed, the client MAY consider the task no longer usable. For a task with `createdAt` of `2025-11-25T10:30:00Z` and `ttlMs` of `60000`, that point is `10:31:00Z`.

Two conditions apply. The backstop is defined only for a non-null `ttlMs`, and the value MAY change over the task's lifetime, so the number in the first response is not necessarily final. Giving up is optional. SEP-2663 is a Final historical record, and the current MCP specification takes precedence.